The Claude Financial Data Analyst README starts its installation by cloning the repository and moving into the project's folder:

```bash
git clone https://github.com/anthropics/anthropic-quickstarts.git
cd anthropic-quickstarts/financial-data-analyst
```

The next step installs the application's dependencies:

```bash
npm install
```

These are the first two steps in the README's setup for Anthropic's chat-based financial analysis app. Adding an API key and starting the development server come afterwards.